Lena is connecting her bookkeeping tool to a protected Model Context Protocol (MCP) server over HTTP. The customer's older sign-in service shows no sign of understanding the field that names a token's target server, so she drafts a switch that leaves the field out for such services.

That switch would break a requirement of the MCP authorization specification (version 2026-07-28). The field is the `resource` parameter from Resource Indicators for OAuth 2.0 (RFC 8707), which carries the canonical URI of the MCP server the token is for. MCP clients MUST send it regardless of whether the authorization server supports it.

Lena deletes the switch and includes `resource` in every authorization request and every token request. For a server at `https://mcp.example.com`, the authorization request contains:

```
&resource=https%3A%2F%2Fmcp.example.com
```